A project office lead spends days turning signed-off project documents into first-draft schedules, then more days chasing status updates and copying risks into a tracker. Cooke, the family-owned seafood company, hands much of this to Claude. Anthropic's August 20, 2026 article says that Cooke's product managers use Claude for three jobs: converting approved charters and requirements into initial project plans, generating status reports, and surfacing risks and issues. Those risks and issues flow directly into Cooke's RAID logs in monday.com, where they are recorded. The work spans roughly 200 projects, counting both active and proposed ones. For the project office lead, the starting condition matters: the input Claude works from is an approved charter and requirements, and the plan it produces is an initial one.